**Q: I assumed I could drop a Python script into `graders/` and have `claude plugin eval` call it to score the output. How do I register it?**

You can't, because `claude plugin eval` in Claude Code has no custom-code graders. A grader is a pass/fail check on what Claude produced during a test case, and it must be one of six built-in types. Four of them, `regex`, `tool_used`, `tool_order`, and `file_exists`, are computed from the run's transcript and files and cost nothing. The other two, `llm` and `baseline`, call a judge model, so they add to the run's cost. Those judge calls use your credentials and count against your plan's usage or your API bill. Express your script's logic with these types instead, such as a `regex` over the reply or a `file_exists` check. The command requires Claude Code v2.1.269 or later.